**Q: My system prompt says production deploys need approval. That's enough to guarantee my Claude Opus 5.6 agent never deploys alone, right?**

No. Writing the rule down is the right first step: when an action needs approval even after the user says to go ahead, state that as a rule in the system prompt. This matters especially with Anthropic's text for reducing check-ins, which tells Claude Opus 5.6 to proceed on an informed user's go-ahead unless a rule requires the approval or the stakes are very high. A prompt is still not a guarantee of behavior. For a rule that must hold every time, such as your deploy gate, enforce it in your application code as well.